Worksheets reach a homeschool planning app by three routes: parents pick them in a form, the app downloads some from publishers, and others already sit on the server. The developer's first version copies everything into a temporary folder before sending it to the Claude API.

That staging step isn't needed with the Anthropic TypeScript SDK (`@anthropic-ai/sdk`). An upload parameter, such as `file` in `client.files.upload()`, takes any of four things: a web `File`, a `Response` from the built-in `fetch`, a Node `fs.ReadStream`, or whatever the SDK's `toFile` helper returns. Each worksheet can be passed in the form it already has. The helper is a named export beside the default client.

```typescript
import Anthropic, { toFile } from "@anthropic-ai/sdk";

const client = new Anthropic();

await client.files.upload({
  file: new File(["spelling list"], "week1.txt", { type: "text/plain" })
});
await client.files.upload({
  file: await fetch("https://somesite/file")
});
await client.files.upload({
  file: await toFile(Buffer.from("math drill"), "file", { type: "text/plain" })
});
```